Six skills and a single agent handle DevExpress reporting work in one Claude marketplace plugin. Web integration falls to `devexpress-reports-aspnetcore` and `devexpress-reports-blazor`, desktop integration to `devexpress-reports-winforms` and `devexpress-reports-wpf`, reports built in code to `devexpress-reports-core`, and layout code to `devexpress-visual-studio-rider-report-design`. DevExpress Report Designer Expert is the agent. The plugin that ships this set is Dx Reporting.